`blocked_domains`, an optional List of String, belongs to the `web_fetch` config of the Anthropic Terraform provider's `anthropic_beta_bedrock_agent` resource. The tool never fetches a URL whose host is one of the domains in this list or a subdomain of one. The attribute cannot be combined with `allowed_domains`, which limits fetching to the domains it names.

```terraform
tools = [{
  agent_toolset_20260401 = {
    configs = [{ web_fetch = { blocked_domains = ["ads.example.com"] } }]
  }
}]
```